**`external_references_present`**

`external_references_present` is what the design-space-explore skill in Anthropic's Claude for Manufacturing plugin records after checking a CAD model for external references. An external reference is a link to geometry in another document, such as an assembly context or a derived part. These references can break silently when a parameter change propagates through them. The skill runs this check once for the model as a whole, unlike the tests it repeats for each parameter the engineer named.